An HR generalist found a court case through Claude that seemed to settle a question about employee discipline, and he was ready to forward it to his manager as the answer. He had used Paxton Legal Research, the Claude marketplace connector for U.S. law, and Paxton's listing addresses exactly this moment. It states that "Legal research requires professional review." It also warns that search results and citation relationships do not establish that an authority is controlling, current, or sufficient for a legal proposition. A case turning up in a search, or being cited by other cases, therefore did not show that it governed his situation, still reflected the law, or was enough to support his conclusion. He opened the source link, saved the citation and sent it to the company's lawyer for review.